**So if Benchling's Claude assistants put everything into standard formats, researchers can compare across studies in ways they couldn't before. Do I have that right?**

Yes, that is the claim in Anthropic's case study on Benchling, the biotech R&D platform. When Claude-powered assistants organize information automatically in standardized formats, researchers can investigate relationships that were previously hidden in disconnected documents. The example given is the correlation between drug formulation and effectiveness across multiple studies. Benchling co-founder Ashu Singhal tied this to how research works: "So much of science is about answering questions off of data."